**Where a failed spawn's error message comes from**

Only the final 512 characters of a failing hook's stderr reach the person inspecting a stuck Claude Code cloud session, so that text should say what to do and must contain no secrets. In a self-hosted environment (public beta, Team and Enterprise) with on-demand runners, this text is called the spawn error, and the script that produces it is the `spawn-runner` hook. To read it, expand the session in the **Activity** tab, whether the session is backing off, labeled **Queued**, or blocked, labeled **Failed**.